Lint errors, merge conflicts and release notes are tedious chores that a developer can automate with Claude, and the tool for the job is Claude Code. The same agentic coding tool suits a programmer facing an error message, who can paste it in and have Claude study the codebase to find and repair the cause. Newcomers to a project can ask it how different pieces fit together. For a new feature, an ordinary English description is the starting point, and Claude produces the code, runs the tests and makes the commits.